**Confirming a Claude Tag domain change from Python without a second request**

After editing an allow or block entry in a Claude Tag Bundle, a Python program can read the result straight from the response, since the call returns the updated entry.

```python
client = anthropic.Anthropic()

domain = client.beta.organization.claude_tag.bundles.domains.update(
    "apr_01Tk7mWb4XcQ9dF2yLs8Vn3e",
    bundle_id="capp_011CZkZjLP1cWxj5EtMmdgbq",
    match={"ports": None, "methods": None, "path_patterns": None},
    action={"type": "block"},
)

print(domain.action.type)
```

Put the `apr_` entry ID first with no keyword, then name `bundle_id`, `match`, and `action`. The method is `client.beta.organization.claude_tag.bundles.domains.update`, from the Claude Tag API beta that only Claude Enterprise organizations have.